An attorney at a construction supplier agreed to a nonstandard warranty term last week to close a deal. She knows why today, but she has learned that months later nobody remembers the reasons behind such exceptions, herself included.

The deal-debrief agent in the Commercial Legal plugin for Claude is designed for that gap. It surfaces recently signed agreements that contain playbook deviations, which are terms that depart from the team's playbook of standard positions. It then prompts the attorney to log context while memory is fresh.

By default the agent runs weekly, on Monday morning. Under that schedule, a recently signed agreement with a deviation, such as her warranty term, comes back to her attention at the start of the week, and she is prompted to record the context herself.